**Exception text from a desktop tool reaches the model unredacted**

A session token, a host name or screen content inside an exception message will be read by the model if a beta computer toolset tool in the Anthropic TypeScript SDK throws it, since nothing is redacted and the run carries on. Fixed phrases are the safe form for error text. This holds for `ToolError` (imported from `@anthropic-ai/sdk/helpers/beta/toolsets`) and for other exceptions alike. The case that halts the run by propagating is a mistake in your own code or options, raised as `ToolsetUsageError`.